**When is a tunnel certificate or token "unknown," and is revoking it enough?**

*Found something on our Claude Enterprise MCP tunnel's page that isn't on the engineer's list. I thought we could revoke it and close the ticket.*

A certificate or token is unknown when no cluster or host uses it and no Owner recognizes it. Both parts have to be true. If they are, the Owner revokes it, with one exception: when the conditions for an unrecorded certificate authority are met (a qualifying case such as a lost CA, a running proxy that might serve it, and no fingerprint on record), no certificate gets revoked. Revoking doesn't end the matter. Revoked or not, your team responds to a compromised tunnel, which means shutting it down and replacing it.